**Q: Some days a press sits idle simply because we have no orders for it. I figured the Claude for Manufacturing daily-production-report skill has Claude strip those hours out of availability automatically. Is that how it works?**

Not automatically. The skill's OEE reference agrees that a machine idle because there was nothing to run is real, common and not a maintenance problem. It does not set a rule for those hours, though.

Availability is run time divided by planned production time, and whether no-demand time is excluded from planned production time is the plant's own definitional choice. That choice is captured at onboarding. The skill tells Claude not to decide it while producing the report, so the hours are excluded only if your plant's definition excludes them.